**Q: I assumed that once a `LanguageModelSession` runs on `ClaudeLanguageModel`, every thrown error is a `ClaudeError`. Can I drop the plain `catch` at the end?**

No, keep it. In the beta Claude for Foundation Models Swift package, `ClaudeError` covers provider errors that don't map onto Apple's `LanguageModelError`. Other failures still reach your code, and the general `catch` placed after your `ClaudeError` cases handles two groups of them. The first is Foundation Models errors, namely guardrails, context length and decoding. The second is transport errors.

```swift
do {
  let response = try await session.respond(to: prompt)
  print(response.content)
} catch ClaudeError.missingCredential {
  // Prompt for an API key.
} catch {
  // Guardrails, context length, decoding, and transport errors land here.
}
```

Because the package targets the server-side language model API in the OS 27 betas, its APIs may change before general availability.